**Does the interview step in the vulnerability agent cookbook ever lower a concern? I'd love a concrete before-and-after.**

Threat T6 is a good example. The Claude Cookbook recipe "The vulnerability detection agent" (April 22, 2026) runs `claude-opus-4-7` in a multi-turn `ClaudeSDKClient` session (Python Claude Agent SDK) that drafts a threat model and then refines it with the owner's answers. T6 covers how the demo CLI `canary` handles `argv[1]`: no canonicalization or allow-list, so it opens symlinks and device nodes such as `/dev/zero`.

The initial draft rated the likelihood unknown, depending on the invoker's privilege. The refined version rated both impact and likelihood low, because the caller is already the user and path tricks cross no privilege boundary.